**Q: Zoom token request is coming back as HTML, sometimes a 404. Wrong endpoint?**

That is the thing to check. The partner-built Zoom plugin in Anthropic's knowledge-work-plugins repository calls using the wrong endpoint a high-frequency mistake on its OAuth troubleshooting page, and it treats both of your symptoms, an HTML response or a 404 from a token call, as a sign to look at the endpoint being called. Its wording is: "If token calls return HTML or 404, check that you are not calling `/oauth/token`."

Compare the address your code actually requests with the full token exchange URL that the plugin gives:

```
https://zoom.us/oauth/token
```

The other Zoom OAuth endpoint on that page, `https://zoom.us/oauth/authorize`, is for user consent rather than token exchange.